Once its agent has worked through several hundred building-permit applications, a municipal planning tool must pick one of three closing messages. The current code guesses by reading the agent's last chat reply.

Claude Managed Agents (beta) states the outcome directly. The bulk job is a dynamic workflow run, and its final status event is always `workflow_run.status_ended`. That event's `result` is a union on `type`:

```json
{"type": "completed"}
{"type": "error", "error": {"type": ..., "message": ...}}
{"type": "stopped"}
```

Switch on `result.type` before touching anything else, because the `error` object exists only on the `error` variant. `completed` means the workflow finished, which does not show that the work passed. `stopped` means the agent stopped the run or the session was archived, without saying which. New values can be added, so an unfamiliar `type` should be treated as a run that ended some other way.